**Q: I set up a federation rule for our Anthropic organization a while ago and lost track of where it's turned on. Is there an API call that tells me which workspaces it covers?**

Yes. The Claude API has an endpoint named List Federation Rule Workspaces for this:

```
GET /v1/organizations/federation_rules/{federation_rule_id}/workspaces
```

Put the rule's ID in the path, and the response lists the workspaces where that federation rule is enabled. The call needs an OAuth access token with the `org:admin` scope, because Admin API keys are not accepted. The list holds only explicit per-workspace enablements, so if the rule uses `applies_to_all_workspaces` or a legacy single `workspace_id`, read those fields on the rule itself as well.